**If downloads from a Claude Managed Agents session shouldn't be saved under `f.filename`, how do I organize them and still know which is which?**

Use IDs for paths and keep the name for display. The `filename` field of a listed file is untrusted, so it should never become a local path. In Python, make one folder per session, name each file by its `f.id`, and print the filename next to the saved path:

```python
import os

out_dir = os.path.join("session_files", session.id)
os.makedirs(out_dir, exist_ok=True)

for f in files.data:
    if not f.downloadable:
        continue
    out_path = os.path.join(out_dir, f.id)
    client.beta.files.download(f.id).write_to_file(out_path)
    print(f"Saved {f.filename} to {out_path}")
```

Here `files` is the result of the beta call `client.beta.files.list(scope_id=session.id, betas=["managed-agents-2026-04-01"])`. The printed line records which name goes with which ID.